Prompt injection, tool poisoning, identity and privilege abuse, memory poisoning and supply chain attacks all belong to what Anthropic, writing on May 27, 2026, called the current threat landscape for agents. Anthropic covers these threats for security and risk leaders in its enterprise deployment guide for autonomous AI agents, titled "Zero Trust for AI agents."